A project's tag value can be set, changed, or removed partway through the range that a report covers. In the Usage and Cost Analytics API on Claude Platform (beta, header `analytics-usage-cost-2026-08-24`), the report then lists that project more than once, under one project ID with different tag values. Every value that has usage or cost receives its own row. This is expected behavior in a report by project and project tag.